**`client.Beta.Sessions.Resources.Add` in the Anthropic Go SDK**

`client.Beta.Sessions.Resources.Add` adds a file resource to a session. It belongs to the beta part of the Anthropic Go SDK (anthropic-sdk-go) and takes three arguments: a `context.Context`, the session's ID as a string, and an `anthropic.BetaSessionResourceAddParams` value. The call sends POST /v1/sessions/{session_id}/resources and gives back an `*anthropic.BetaManagedAgentsFileResource` along with an error. The name is `Add`; the Resources service has no method called `New`.

```go
// params is an anthropic.BetaSessionResourceAddParams value
fileResource, err := client.Beta.Sessions.Resources.Add(ctx, sessionID, params)
```